Office traffic at a manufacturing company runs through a proxy and a firewall, and the systems administrator remembers a tool launch where dozens of people reported the same connection failure within an hour. He is about to announce Claude Code and wants to find such problems first.

The Claude Code communications kit puts this check ahead of the announcement. He should test Claude Desktop sign-in on at least one machine in the company's own environment, since Claude Code is built into Claude Desktop's Code tab. If the company is also offering the terminal route, he should test the install command too:

```
curl -fsSL https://claude.ai/install.sh | bash
```

The purpose is to catch proxy or firewall issues on one machine before 200 people hit them. If only Claude Desktop is being offered, the sign-in test is the one he needs.